**Q: I enabled clear_tool_uses with a 150K trigger, but my giant tool result is still there several turns later. Is it broken?**

Probably not. This context editing edit on the Claude API (beta `context-management-2025-06-27`) doesn't remove a result when it lands. It fires only after accumulated content pushes the conversation past the trigger. In the Claude Cookbook's cost optimization notebook (August 9, 2026), a claims ledger raised context to 148,560 tokens on turn 2, just under the 150,000 threshold. It stayed through turns 3, 4 and 5 as the total crept up to 149,850, and on turn 6 the edit fired and context dropped to 14,799 tokens. Before lowering the trigger, remember that each clear invalidates the prompt cache from the edited point forward.